**`rbacGroupDefault` for Claude Code managed settings (Anthropic TypeScript SDK, beta)**

`client.beta.organization.claudeCode.managedSettings.rbacGroupDefault` represents the RBAC (role-based access control) group default for an organization's Claude Code managed settings. The Anthropic TypeScript SDK gives this beta resource two methods. `retrieve` reads the default with GET /v1/organizations/claude_code/managed_settings/rbac_group_default, and `update` changes it with POST to the identical path. Each accepts a params object without an ID and returns `BetaClaudeCodeRBACGroupDefaultManagedSettings`.

```typescript
const current = await client.beta.organization.claudeCode.managedSettings.rbacGroupDefault.retrieve({ ...params });
const changed = await client.beta.organization.claudeCode.managedSettings.rbacGroupDefault.update({ ...params });
```